**`CLAUDE-SECURITY-RESULTS.md` after an attack surface analysis**

`CLAUDE-SECURITY-RESULTS.md` is the file to read after an attack surface analysis in the Claude Security plugin for Claude Code. It reads `verified` or `unverified`, and an `unverified` report says why. Its Coverage section states what each stage left out. The analysis writes the same report files as a scan, into `CLAUDE-SECURITY-<timestamp>/` in the folder where Claude Code was started. Each stage also has its own folder, which holds its report, full lists and evidence.